**Enterprise search in Claude: what it is and how it answers**

Enterprise search is a feature for users on Claude for Work plans, which means Team and Enterprise. It takes the form of a pre-configured project called "Ask Your Org" that sits in the Claude sidebar. The project gives an organization one place to search across its knowledge sources, including Slack, Microsoft 365 and other work apps. Each app is reached through a connector, the integration that links Claude to that service.

A question asked inside the project goes to all of the data sources that the user has connected. Claude looks through material such as SharePoint documents, Slack conversations, Gmail threads and Google Drive files, and then synthesizes what it finds into a single response with source citations.

The results are generated by making MCP calls to the connected services, MCP being an open standard. There is no external indexing, so no data from those services is indexed in Anthropic's systems for serving queries.

Five kinds of work benefit in particular:

- **Executive briefings** cover questions such as "What happened yesterday while I was out?"
- **Project research** includes prompts such as "What are the current blockers on the Infrastructure project?"
- **Policy and process questions** range from "What is our vacation policy?" to "How do I submit an expense report?"
- **Onboarding** lets a new colleague ask "How does our authentication system work?"
- **Performance reviews** can start from "Summarize team contributions to the Platform initiative".